`"mode": "best_effort"` fits retries where delivering an answer outranks saving money. It is an option of fallback credit, the Claude Messages API beta that discounts retrying a refused request on another model. With it, a token that fails costs you the discount but not the response:

```python
fallback_credit_token={"token": token, "mode": "best_effort"}
```

It is the wrong choice when your code should decide what happens after a rejection. For that, send the token as a plain string, catch the 400 error, and run your own recovery steps.